**Questions from a finance team about Claude usage and cost data**

*Can we match our records against Anthropic billing?*
Yes. Cost reconciliation is one purpose of the Usage and Cost API, a legacy API supported for Claude Console organizations. It also yields precise token counts, so usage tracking need not rest only on response token counting.

*Can one report cover all of our child organizations?*
It can, with Centralized Management. Create an API key with the `read:analytics` scope at the parent organization level, and use it with the Usage and Cost Analytics API (beta) to read usage and cost across the children together.

*Do we have to write code?*
No. Partner platforms ship integrations with dashboards, alerting and analytics for Claude API usage and cost. Harness and Vantage are FinOps platforms, the first for cloud and AI cost management and the second for LLM cost and usage observability. CloudZero tracks and forecasts costs, and Tempo attributes usage and cost to Jira work items. For observability, Datadog has LLM Observability with automatic tracing and monitoring, Grafana Cloud has an agentless integration with out-of-the-box dashboards and alerts, and Honeycomb handles querying and visualization through OpenTelemetry.

*Our Console organization wants the Claude Enterprise Analytics API cost and usage endpoints. Is that possible?*
No. Those legacy endpoints take an Analytics API key and are limited to Claude Enterprise (claude.ai) organizations. A Claude Console organization can call the Usage and Cost Analytics API with an Admin API credential.